Dev maintains the booking system for a chain of climbing gyms. He wants his agent to check class availability, but that lookup is a function inside his own application. How does a hosted agent call it?

Claude Managed Agents supports custom tools, which the client executes. Dev defines one with this shape:

```
{"type":"custom", name, description, input_schema}
```

The exchange has four steps. The agent emits `agent.custom_tool_use`. The session idles with `requires_action`. Dev's application runs the function. It then sends `user.custom_tool_result` carrying the `custom_tool_use_id`.

If the lookup were offered by an MCP server, he would take a different route and add an MCP toolset:

```json
{"type":"mcp_toolset","mcp_server_name":"…"}
```

That entry references a server listed in the agent's `mcp_servers`.